**Q: If I start a Cowork task without putting it in any project, what does Claude know going in?**

Outside a project, each Claude Cowork session starts fresh, with two exceptions. One is your global instructions, the standing brief from Settings that applies to every session. The other is whatever Claude remembers on its own from your conversations, and this one comes with conditions: memory has to be on, and the task has to run remotely. If either condition isn't met, your global instructions are the only thing that carries in. Work that should build on earlier sessions fits better inside a project, where each conversation adds to what Claude knows about that work.